**New to this. If Claude's ordinary text reply runs out of tokens inside the TypeScript tool runner, do I have to catch an error?**

No. When a turn ends with `stop_reason` `max_tokens` and contains only a text answer with no tool call, the beta tool runner in `@anthropic-ai/sdk` (`client.beta.messages.toolRunner`) simply ends its loop. The shortened text is returned as the final message, and its `stop_reason` tells you that it was cut off.

The case that needs a guard is `max_tokens` on a turn that holds a `tool_use` block, which is Claude's request to call a tool. That input may be truncated and still pass schema validation, so your loop should stop before the runner executes it.